A fund accountant at month end finds one row where the general ledger and the trading subledger disagree. She wants to know which original entry caused the gap. Anthropic's GitHub repository anthropics/financial-services, titled Claude for Financial Services, has a skill for this: break-trace, part of the GL Reconciler agent plugin, at `plugins/agent-plugins/gl-reconciler/skills/break-trace/SKILL.md`.

A reconciliation break is a row where the GL (general ledger) and the subledger fail to match. The skill has Claude root-cause it by following the audit trail from the break row back to the originating entry on each side, then stating what differs and why. The repository's agents can be installed as Claude Cowork plugins or deployed through the Claude Managed Agents API, and they draft work for review by a qualified professional.